`/claude-api cost-optimize` is a Claude Code command that runs a holistic cost audit of application code that uses the Claude API.

```
/claude-api cost-optimize
```

Its first step is finding where tokens go. It uses the organization's usage and cost reports if a Claude Admin API key is available, or the `usage` object on each API response if the application logs it. Failing both, it reads the request-building code and makes an estimate.